**Briefing: the scheduled renewals report from renewal-watcher**

**What it is.** renewal-watcher is an agent in the commercial-legal plugin of Anthropic's claude-for-legal repository. It runs the plugin's renewal-tracker skill on a schedule, once a week unless configured otherwise, and posts the "coming up" report, the skill's Mode 2, which is the agent's primary output.

**Where it lands.** The destination is the channel named in the plugin's CLAUDE.md config file, under `## House style`, where the team records where work product goes.

**What it covers.** By default the report looks 90 days ahead and groups contracts by days until the cancel-by deadline, computed as `cancel_by_effective - today`. Red means 0–13 days and includes today, orange means 14–44 days, and yellow means 45–89 days. Anything 90 or more days away is left out unless the user passed `--horizon` beyond 90.

**What it looks like.** Every band has its own table in this shape:

```markdown
| Counterparty | Cancel by | Renewal date | Annual $ | Owner | Notes |
|---|---|---|---|---|---|
| [name] | **[date]** | [date] | $[n] | [email] | [notes] |
```

A checklist of recommended actions comes last:

```markdown
- [ ] [Counterparty] — ping [business owner]: do we want to keep this?
- [ ] [Counterparty] — pricing is uncapped; get a quote from an alternative before we lose leverage
```

**What remains with people.** The skill cancels nothing and makes no decision about renewing. It surfaces the deadline and the business owner so that the team knows when to decide. Reading contracts for renewal dates is also outside its job, since that happens at review time. A register entry that lacks a renewal date was added manually, and someone needs to fill in the gap.